More work than headcount allows is the problem Anthropic identifies in government teams. Its answer is to hand case processing, coding, drafting, research, and document review to Claude, whose reasoning staff can examine before making a decision. Anthropic says this frees staff for the people and policies they serve, and it names international institutions, national agencies, and local governments as bodies that already rely on Claude.